Two routes lead to an OAuth access token with the `org:admin` scope: running `ant auth login --scope org:admin`, or obtaining the token through a workload identity federation rule, abbreviated WIF. Someone who holds only an Admin API key must use one of these routes before checking a service account's workspace membership, since such keys are refused by the Claude API endpoint that does the check, Get Service Account Workspace Member.